`sources.instructions`, `sources.model` and `sources.reply_mode` share one layout in the `anthropic_beta_claude_tag_slack_channel` resource of the Anthropic Terraform provider, which represents a Slack channel set up for Claude Tag. Each of the three holds an identical set of six nested attributes, all read-only and all of the Attributes type:

```text
default
slack_channel
slack_default
slack_grid_channel
slack_parent_channel
slack_workspace
```